`client.beta().environments().list()` and `client.beta().environments().retrieve(...)` are the two read calls for environments in Claude Managed Agents when using the Anthropic Java SDK. The first returns the list of environments. The second takes an environment ID and returns that one environment. Both sit in the SDK's beta namespace, reached through `client.beta()`.

```java
var environments = client.beta().environments().list();
var env = client.beta().environments().retrieve(environment.id());
```

In this code, `environment` is the object that an earlier `client.beta().environments().create(...)` call returned.